Marisol's scoring script tries to find the final answer in Claude's long research replies by taking the last sentence, and it often grabs the wrong text. The agentic search harness in the Claude Cookbook notebook published on June 25, 2026, which tests `claude-sonnet-5-5` on the Messages API, solves this in the prompt. It wraps the question in `<question>` tags, allows planning of any length with many searches, and asks for a concise answer in `<result>` tags:

```
I want you to answer the following question.

<question>...</question>

First plan out your response. This part can be as long as needed. You may need to run many searches, this is totally fine.

Then provide a short and concise answer in <result> tags. For questions expecting multiple answers, separate them with commas.
```

Marisol's grader can then extract the tagged text cleanly.